Frontend developer Oluwaseun must display a shopping assistant's product cards and quick replies inside an existing app, and asks where the contract for those events is written.

In `anthropics/commerce-agents`, the app renders the event stream. `examples/web-shared/protocol.ts` mirrors the event list in `commerce_common/streaming.py`, and `turn.ts` shows a `ui_partial` being replaced by its `ui`. Cards correspond to the role's `PRESENTATION_COMPONENTS` in `enrichment.py`, with the payload model in `tools/presentation.py` as each card's props. `present_suggestions` renders as chips on the composer. The commerce-builder command `/scaffold-commerce-agent` records one row per component, marking an existing card or a new one.

A project without a frontend starts from the `examples/retail/` web apps over `examples/web-shared/`, running this in `examples/`:

```
npm ci
```